**Introducing or revising a tool mid-conversation**

Modifying definitions in the top-level `tools` array invalidates the entire Claude prompt cache: tools, system and messages. When an agent needs a new tool or an updated definition after the conversation has begun, the definition can travel in an appended system-role message on a supported model. A cache hit is not guaranteed, since some situations still produce a miss. Two more conditions apply: the platform must accept the beta, and the request must send the `inline-tools-2026-09-15` beta header. The block that holds the definition is named `tool_addition`.